A Skill that both reads files and uses network tools deserves consideration for the risk of the pairing, in addition to each capability separately. To see such combinations, an enterprise reviewer writes an inventory of every bash command, file operation and tool reference that the Agent Skill instructs Claude to run. In the risk tier assessment, these instructions come under the indicator named tool calls, rated Medium concern.